**Q: I believe Atlan's AEO plugin can tell me each week whether the fixes I made earlier paid off. Am I remembering correctly?**

You are. The `weekly-ai-visibility-report` skill, part of Atlan's "AEO Skills: AI Visibility Audit and Reports" plugin in the Claude marketplace, produces a weekly report that includes whether past fixes worked. The same report covers AI citations and brand mentions, along with the competitors that were cited instead of you. Atlan's listing says to use the skill when a user asks for a weekly AEO (answer engine optimization) report, asks about AI share of voice, or wants to share a report.